**A duration change that keeps the cache intact**

Only the newest turn was written, and all earlier content was read from the prompt cache, in 12 of 12 Messages API tests across Claude Haiku 5.5, Claude Sonnet 5.5, Claude Opus 5.5 and Claude Fable 5.1. The opposite change, from 5 minutes up to 1 hour, rewrote the whole prompt once a turn was added. The direction that avoided the rewrite was a 5-minute request sent in a conversation already cached at 1 hour.